Tomasz, new on a team that makes training software, has to lay out the skeleton of a Windows program that logs in to Zoom's developer kit, joins a meeting and shuts down cleanly. He wants the order of the steps.

The video bot example in the Zoom plugin (partner-built/zoom-plugin in anthropics/knowledge-work-plugins) runs the Windows Meeting SDK in four stages: initialize with `InitSDK`, authenticate with a JWT, run a Windows message loop, and finish with `CleanUPSDK()`. The auth event listener triggers the function `JoinMeeting`.

```cpp
void SDKAuth() {
    CreateAuthService(&authService);
    authService->SetEvent(new AuthServiceEventListener(&JoinMeeting));

    AuthContext ctx;
    ctx.jwt_token = L"your_jwt_token";
    authService->SDKAuth(ctx);
}

int main() {
    InitParam initParam;
    initParam.strWebDomain = L"https://zoom.us";
    InitSDK(initParam);

    SDKAuth();

    MSG msg;
    while (GetMessage(&msg, nullptr, 0, 0)) {
        TranslateMessage(&msg);
        DispatchMessage(&msg);
    }

    CleanUPSDK();
    return 0;
}
```

`main` never calls `JoinMeeting` directly; the listener does.